Two places let a Claude Science user switch on automatic checking of analyses that ran code: claude.ai/science, which has an **Auto-review** setting, and the **Reviewer settings** icon next to **Review** in the chat's activity panel, which also switches it off. The feature, auto-review, starts out disabled and uses up usage faster once enabled. Team and Enterprise members need an Owner's permission beforehand. Users who leave it off or lack access keep the on-demand Reviewer, which checks claims and figures against code and output.